Before a photographer's archive tool removes an album, its builder wants a styled yes-or-no prompt whose main button says "Delete album" rather than a generic word. The confirm dialog template in the `build-mcp-app` skill, part of the `mcp-server-dev` plugin in anthropics/claude-plugins-official, supports this. Its tool returns:

```
{ content: [{ type: "text", text: JSON.stringify({ message, confirmLabel? }) }] }
```

The widget shows `message` above two buttons, Cancel and Confirm. When `confirmLabel` is present, it replaces the Confirm button's text:

```js
if (confirmLabel) document.getElementById("confirm").textContent = confirmLabel;
```

Clicking sends a user message: "Cancelled." from Cancel and "Confirmed." from the other button, whatever its label says. The skill notes that for simple confirmation, elicitation (a native form) is preferred; this widget is for cases needing custom styling or extra context.